**Rate limits with server-side fallback**

Server-side fallback (beta) on the Claude API counts rate limits per attempt. Every attempt that runs uses its own model's limits, even one that declined. A turn served by sticky routing, which sends the request straight to a fallback model that answered earlier, counts against the fallback model's limits only. When a rate limit blocks an attempt, it consumes no tokens and is counted as one request.